`anthropic.omit` in the Claude Python SDK leaves a parameter out of a request. It lets one helper serve both the first request and every retry under the fallback credit beta, where a refusal's token earns cache read prices on another model. When `token` is `None`, `fallback_credit_token` isn't sent.

```python
def send(
    model: str, messages: list[BetaMessageParam], token: str | None = None
) -> BetaMessage:
    return client.beta.messages.create(
        model=model,
        max_tokens=1024,
        cache_control={"type": "ephemeral"},
        messages=messages,
        fallback_credit_token=token or anthropic.omit,
        betas=["fallback-credit-2026-07-01"],
    )
```